Exporting a session's workspace from a Docker Compose deployment of self-hosted Claude Managed Agents starts with locating its volume by label. Read the project and session ID from the volume's name, which follows `<project>-ws-<session-id>`. After checking that the volume is there, mount it read-only and let `tar` in the `$project-sandbox` image write `workspace-$session.tar`:

```bash
docker volume ls --filter label=cma-server.workspace=true

project=<project>
session=<session-id>
docker volume inspect "$project-ws-$session" >/dev/null &&
docker run --rm --pull never --user 0 --entrypoint tar \
  --mount "type=volume,source=$project-ws-$session,target=/workspace,readonly" \
  "$project-sandbox" -C /workspace -cf - . > "workspace-$session.tar"
```